After an acquisition, a property-listing service has to move its description generator from the Claude API to the parent company's Amazon Bedrock setup. The developer plans to copy the config file across unchanged, including the line that names the model.

That line needs an edit. Claude Fable 5.2 has one ID on Amazon Bedrock (bedrock-runtime) and another on the remaining platforms:

| Platform | Model ID |
| :---- | :---- |
| Claude API | `claude-fable-5-2` |
| Amazon Bedrock (bedrock-runtime) | `global.anthropic.claude-fable-5-2` |
| Microsoft Foundry | `claude-fable-5-2` |
| Claude Platform on AWS | `claude-fable-5-2` |
| Claude Models on Google Cloud (Google managed or Anthropic managed) | `claude-fable-5-2` |

The Bedrock config therefore takes `global.anthropic.claude-fable-5-2`. Claude Platform on AWS is a separate platform from Amazon Bedrock, and it keeps the short ID.